A link between a cloud account and your Anthropic organization shows that you administer the AWS account, Google Cloud project, or Azure subscription. It isn't an approval. Each Anthropic program still has to be approved for your organization, and some programs have access levels that you turn on for each account. Programs with an existing approval can apply as soon as the account is linked, so link only those accounts that should have them.